Exploring the full transcript of a Claude Code session, and not just its last turn, calls for attaching to that session directly. The key for this is enter, pressed from the list of sessions in agent view, the feature that Anthropic introduced on May 11, 2026 to manage all Claude Code sessions in one place.